**I'm new to the Claude API. Claude Haiku 5.5 has a different tokenizer from Haiku 4.5, so I assume I have to rewrite how I build requests and parse responses?**

Not because of the tokenizer. The shape of Claude API requests and responses doesn't depend on it. A tokenizer only determines how text is divided into tokens, so what shifts on Claude Haiku 5.5 is anything you measure or budget in tokens: prompt sizes, `max_tokens` values and cost estimates. The same text counts as roughly 30 percent more tokens than on Claude Haiku 4.5.

Other Haiku 5.5 changes, unrelated to tokenization, can require code edits. For example, adaptive thinking is on by default, so a response can begin with `thinking` blocks, and your parser should pick content blocks by their `type` field instead of reading the first one.